**What an unsandboxed process exposes**

SSH keys, browser session tokens and cloud CLI credentials in `~/.aws` or `~/.config/gcloud` are all within reach of code running as a user with no sandbox. So are persistence points such as `~/.bashrc`, cron, systemd units and login items. This full ambient authority is why claude-opus-4-7 gave a critical rating to threat T10, post-exploitation blast radius, for the unsandboxed `canary` demo program. The rating appears in the refined threat model of the Claude Cookbook's vulnerability detection agent recipe (April 22, 2026), which uses the Claude Agent SDK for Python.